**I want to broadcast a Zoom Video SDK session from my Linux app. I think I pass an RTMP address and a stream key to some helper. Is that about right?**

Yes, with one more argument. In the Zoom Video SDK for Linux, streaming goes through `IZoomVideoSDKLiveStreamHelper`, which `getLiveStreamHelper()` returns. Its `startLiveStream()` method takes three values: the RTMP URL, the stream key and a broadcast URL. Call it only after `canStartLiveStream()` has returned `ZoomVideoSDKErrors_Success`. The Zoom plugin's video-sdk/linux skill gives this example, where `video_sdk_obj` is the SDK instance:

```cpp
IZoomVideoSDKLiveStreamHelper* ls = video_sdk_obj->getLiveStreamHelper();
if (ls->canStartLiveStream() == ZoomVideoSDKErrors_Success) {
    ls->startLiveStream("rtmp://...", "stream-key", "broadcast-url");
}
```

The three strings are placeholders for your own values.